**Is `GHA_Deploy` a valid name for a federation rule? What are the naming limits for WIF resources?**

`GHA_Deploy` is invalid because it has capital letters and an underscore. In Claude Platform's Workload Identity Federation (WIF), the names of service accounts, federation issuers and federation rules follow three requirements:

- They match `^[a-z0-9-]+$`, which allows only lowercase letters, digits and hyphens.
- They are 1 to 255 characters long.
- They are unique within the organization for each resource type.

Names such as `gha-deploy`, `github-actions` and `inference-worker` fit the pattern. Uniqueness is checked per type, so two federation rules in one organization cannot both be called `gha-deploy`, while a rule and a service account are different types and can share a name.